**My Claude Code mod loads a saved setting into `$.state` during `session.start`. After `/clear` it's back to the default. Doesn't `session.start` fire again on a clear?**

No, and that explains the lost value. In Claude Code, `/clear`, `/resume` and `/branch` each reset a mod's `$.state` to its defaults, and `session.start` doesn't fire again after any of them. The code that loads your saved setting therefore never reruns. The symptom is either a value that resets or a saved value that gets replaced by its default. To fix it, load the saved value again in a `classic.SessionStart` hook instead of relying on `session.start` alone.